**Overriding or removing the `dialogExpiry` deadline in Claude Code**

The dialogs that Claude Code's `dialogExpiry` setting covers can be given a different deadline, or none, without editing that setting. A number of milliseconds supplied through the environment wins over `dialogExpiry`, while `0` or a negative value removes the deadline. The variable for this is `CLAUDE_CODE_USER_DIALOG_TIMEOUT_MS`. Putting it in project or local settings has no effect, since it is ignored there. To switch the deadline off for one terminal session:

```bash
export CLAUDE_CODE_USER_DIALOG_TIMEOUT_MS="0"
claude
```